**Q: What license are the Claude Agent SDK demos under? And since Anthropic wrote them, should I think of them as finished products?**

The code in `anthropics/claude-agent-sdk-demos` is under the MIT license. It is sample code for demonstration purposes, and the applications are provided as-is, so think of them as examples and not as finished products. They are intended for local development only and should not be deployed to production or used at scale.

If something goes wrong, the place to look depends on the problem. Issues with a demo go to GitHub Issues, questions about the Claude Agent SDK itself are covered by the SDK documentation, and API questions go to Anthropic Support at support.anthropic.com.